# Choosing a Follow-Up Analysis After `/explore-data`

The seventh and final workflow step of `/explore-data`, a skill in the data analyst plugin of Anthropic's knowledge-work-plugins repository, tells Claude to suggest 3-5 specific analyses the user could run next. It offers five example patterns, and each names the kind of column it needs.

**If a numeric column is skewed,** the fitting pattern is "Distribution deep-dive on [skewed_column] to understand outliers". The skill sorts distributions into six shapes. Skewed right means a long tail of high values, as is common for revenue and session duration, while skewed left means a long tail of low values and is less common. The remaining shapes are normal (bell-shaped, with mean near median), bimodal (two peaks, suggesting two distinct populations), power law (many small values and few very large ones, common for user activity) and uniform (roughly equal frequency across the range, often synthetic or random).

**If two metrics move together,** use "Correlation analysis between [metric_a] and [metric_b]". The skill has Claude compute a correlation matrix over all metric pairs, flag those with a correlation coefficient of |r| > 0.7 for investigation, and check for non-linear relationships, for example quadratic or logarithmic. Claude is also told to flag explicitly that correlation does not imply causation.

**If a column looks problematic,** use "Data quality investigation on [problematic_column]".

**If the table has a metric, a time column and a dimension** (a categorical attribute for grouping or filtering), use "Trend analysis on [metric] by [time_column] grouped by [dimension]".

**If it has a date column and a status column,** use "Cohort analysis using [date_column] and [status_column]".